**Where can I see how data actually moves through an MCP tunnel?** *I noticed the feature isn't eligible for zero data retention, and I'm curious what explanation comes with that and who else is in the path.*

The detail attached to the zero data retention (ZDR) status is that MCP tunnels on Claude Platform are a research preview. For the data-flow boundary and the subprocessor details, read Security model on the MCP tunnels on Claude Platform page.

Cloudflare supplies the outbound transport and acts as a subprocessor for this research preview. It cannot read Model Context Protocol (MCP) request or response payloads. It does receive connection metadata: the egress IP address of the host running cloudflared (Cloudflare's tunnel connector), a cloudflared host fingerprint, connection timing and byte-volume, and your tunnel's `*.tunnel.anthropic.com` subdomain.